**Version and beta values for redacting a memory version on Amazon Bedrock**

The values `2026-10-21` and `managed-agents-2026-04-01` appear in the sample request for redacting a memory version, a single recorded change to a memory, with the Claude API on Amazon Bedrock. The first goes in the `anthropic-version` header, which holds a string. The second goes in the `anthropic-beta` header, which holds an array of AnthropicBeta values.

```
anthropic-version: 2026-10-21
anthropic-beta: managed-agents-2026-04-01
```

The beta Redact a Memory Version endpoint treats both headers as optional.